A procurement specialist is listing the company's cloud contracts. One division buys from AWS, another from Google, and a recent acquisition uses Microsoft. He needs to know whether one internal service for Claude Code can forward requests to whichever of these vendors a division pays.

Claude apps gateway can. It is a self-hosted service between Claude Code clients and model providers, and it calls each provider an upstream. An upstream can be any of these:

- Amazon Bedrock
- Claude Platform on AWS
- Claude Models on Google Cloud (Anthropic managed)
- Google Cloud's Agent Platform
- Microsoft Foundry
- the Anthropic API

All three vendors appear on the list, with two options each for AWS and Google Cloud. The platform team names its choices in the `upstreams` block of `gateway.yaml`, and identity provider groups can map to upstreams, which suits divisions with different vendors.